**Someone told me compaction is the Claude feature for dropping stale tool results, so I was about to use `BetaCompact20260112EditParam` in Go. Correct?**

Clearing old tool results has its own edit. In the Anthropic Go SDK it is `BetaClearToolUses20250919EditParam`, a beta context-editing edit that is separate from compaction. Enable it with the beta `anthropic.AnthropicBetaContextManagement2025_06_27` rather than `compact-2026-01-12`, and configure it through three fields: `Trigger`, `Keep` and `ClearAtLeast`.

```go
Betas: []anthropic.AnthropicBeta{anthropic.AnthropicBetaContextManagement2025_06_27},
ContextManagement: anthropic.BetaContextManagementConfigParam{
    Edits: []anthropic.BetaContextManagementConfigEditUnionParam{
        {OfClearToolUses20250919: &anthropic.BetaClearToolUses20250919EditParam{
            Trigger:      anthropic.BetaClearToolUses20250919EditTriggerUnionParam{OfInputTokens: &anthropic.BetaInputTokensTriggerParam{Value: 30000}},
            Keep:         anthropic.BetaToolUsesKeepParam{Value: 3},
            ClearAtLeast: anthropic.BetaInputTokensClearAtLeastParam{Value: 5000},
        }},
    },
},
```

Both fields belong to `anthropic.BetaMessageNewParams`, which you send to the Claude API with `client.Beta.Messages.New`. The values 30000, 3 and 5000 are example settings.